Headless deployment of a new agent in Anthropic's Claude for Legal repository calls for a matching directory, which contributors add when they want that kind of deployment:

```
managed-agent-cookbooks/<name>/
```

The agent itself is defined separately, in a markdown file inside its plugin that carries the system prompt together with scheduling frontmatter. That definition file is added as `<plugin>/agents/<name>.md`.